`--workspace-id` is one of two ways to give the Claude Platform `ant` CLI a workspace when the API key is a personal or service account key scoped to the organization. It takes a `wrkspc_...` ID:

```bash
ant messages create \
  --workspace-id wrkspc_01... \
  --model claude-opus-5-6 \
  --max-tokens 1024 \
  --message '{role: user, content: "Hello, Claude"}'
```

The other way is the `ANTHROPIC_WORKSPACE_ID` environment variable. The CLI reads that variable automatically, so a command run with it set doesn't need the flag.